**The conclusion of "Prompting for frontend aesthetics"**

"Prompting for frontend aesthetics," a Claude Cookbook guide published on October 21, 2025 whose notebook calls `claude-sonnet-5-5`, concludes that Claude has strong design capabilities but defaults to safe, generic choices. It names three techniques that reliably produce more distinctive output: targeting specific design dimensions such as typography or color, referencing concrete inspirations such as IDE themes, and explicitly avoiding common defaults such as purple gradients on white backgrounds.